An online tutoring company groups files by course, not by resource type. Its developer wonders how the CLI will tell an agent from an environment when pointed at the whole folder.

While walking a directory, `ant apply` (the command that creates and updates Claude API resources from files, CLI version 1.30.0 or later) works out each file's kind by trying three rules in order and stopping at the first match:

1. The file has a top-level `type` field.
2. The file sits directly in `agents/`, `environments/`, `memory_stores/`, `deployments/`, or `vaults/`.
3. The file name begins with the kind, as in `environment_staging.md`.

A file named `environment_staging.md` inside a course folder is thus read as an environment through rule three. An explicit `type` outranks both location and name. Vaults are excluded from the name rule, so they need `vaults/` or `type: vault`.